`com.anthropic.models` is the namespace of `EnforcedSpendLimitReachedException`, the Claude API Java SDK class for the error code `enforced_spend_limit_reached`. That location is no guarantee for other codes, whose classes might sit in different namespaces, and the same caution holds across the Claude API SDKs (latest versions). Each class is named after its code, so a search of the SDK's source code for the class name reveals where it is defined.